Three engineers at a robotics startup worked from one Claude project of test plans. Its creator, Wen, invited only the other two rather than the whole company. Wen has now left and been removed from the organization, and Olu checks the "Team" tab, finds nothing, and assumes the project is lost.

He is looking in the wrong place. In a Claude Team or Enterprise organization, a project that a removed member shared with specific users only appears under the "Shared with me" tab, and it appears there for those specific users. Olu and the other invited engineer will both find it in that tab.

The "Team" tab is where a removed member's project shows up if it had been shared with the entire organization.